A network engineer reviewing a design for Claude Code access sees a Cloud Run service that must talk to a private database and also to Google's public endpoints. He pencils in a Cloud NAT gateway.

He can erase it. In the Google Cloud worked example for Claude apps gateway (not a supported production deployment), the Cloud Run service uses Direct VPC egress, set by three flags on `gcloud run deploy`:

```bash
--network="$VPC" --subnet=cc-gateway-subnet --vpc-egress=private-ranges-only
```

With these flags the gateway reaches the Cloud SQL private IP directly. Its public traffic takes another path: calls to Google Cloud's Agent Platform endpoints, which serve the models, and to `accounts.google.com`, which handles sign-in, go straight to the internet rather than through the VPC. Cloud NAT is therefore unnecessary.